**If I resend the full history along with the summary, won't Claude get both and defeat the purpose of compacting?**

No. When the Claude Messages API receives a `compaction` block, which is the summary produced by threshold compaction (beta `compact-2026-01-12`, edit `compact_20260112`), it ignores all content blocks positioned before it. You can leave the original messages in your list, and the API removes the compacted content for you.

Resending everything is also the only approach that is always safe with async tools, because a tool call can still be running at the `compaction` block. One exception applies to the removal: a block whose `content` is `null` holds no summary, so the API ignores that block and nothing is compacted.